Filling in a config file for a pharmacy chain's shift-swap bot, a developer pauses at the model field. A colleague's older Amazon Bedrock project writes model names with `anthropic.` in front, and she wonders whether going through AWS means she must do the same.

Her bot uses Claude Platform on AWS, which Anthropic operates, and it takes the bare first-party model IDs. The right value is `claude-opus-5-6` or `claude-sonnet-5-6` with no provider prefix, and adding `anthropic.` is a mistake here. Prefixed IDs belong to Bedrock, a separate, partner-operated service. In Python the call reads:

```python
from anthropic import AnthropicAWS

client = AnthropicAWS()
client.messages.create(
    model="claude-opus-5-6",
    max_tokens=1024,
    messages=[{"role": "user", "content": "Hello"}],
)
```

The client here takes its required region and workspace ID from `AWS_REGION` and `ANTHROPIC_AWS_WORKSPACE_ID`.